`content_block_stop` marks the end of each tool call when a Claude API response is streamed, and it supports one deliberate exception to a standard agent-loop rule. Normally the loop checks the stop reason before running any tool. An independent, read-only tool may instead start as soon as its own `content_block_stop` arrives. Two safeguards apply. Validate the parsed input against the tool's schema before launching, and discard the result if the response ends with any stop reason other than `tool_use`.